**One plugin, two places that name it**

Hana writes onboarding guides and needs to tell new hires which name to type where. She finds a plugin's name declared in two files and wonders which one matters.

Both do. A plugin distributed through a Claude Code marketplace has an entry name in `marketplace.json` and a manifest name in its own `plugin.json`.

The entry name forms the install id, `<entry-name>@<marketplace>`. Users type that id to install, `claude plugin list` shows it, and Claude Code writes it as the key under `enabledPlugins` in their settings file.

The manifest name is the prefix on the plugin's skills, as in `/my-first-plugin:hello`, and it is the name `claude plugin details` takes.

```bash
claude plugin install my-first-plugin@my-marketplace   # entry name
claude plugin details my-first-plugin                  # manifest name
```

The two names should be kept the same, so her guide can use one name throughout.